The federated identity in a VPC Service Controls ingress rule for a Claude Tag Google Cloud identity connection is entered as the same `principal://` or `principalSet://` member that you granted access to. A rule can name individual agents, where an agent is Claude's identity in one Slack channel. Such a rule needs maintenance: update it when you add an agent or when an agent's ID changes.